The `ant auth login` command of the Anthropic CLI does three things: it opens a browser, exchanges the sign-in for a short-lived token, and saves the result as an OAuth profile. With that profile in place, there is no static API key to manage. The command is interactive and is intended for development on your own machine. CI jobs, servers and containers are non-interactive workloads, and they should authenticate to the Claude API with Workload Identity Federation.